**Removing the startup delay in Zoom RTMS transcription**

Transcription that takes a noticeable while to settle at the start is a sign that Zoom RTMS is detecting and switching languages automatically. An app that wants one fixed language can name it and turn the detection off; for English the setting is `transcript: { content_type: 5, src_language: 9, enable_lid: false }`. The feature disabled by `enable_lid: false` is Language Identification, or LID, as the RTMS skill of the partner-built Zoom Plugin for Claude explains under Transcript Language Delay.